"How Outtake built a cyber investigator on Claude" is an article that Anthropic published on July 22, 2026, written by Michael Segner. It belongs to the series "How startups build with Claude," which highlights how startups are transforming their industries with AI. The piece describes how the AI cybersecurity company Outtake built the Recon Agent, a long-running autonomous cyber investigator, on Claude. The team used two Anthropic tools for the work: Claude Code and the Claude Agent SDK.